**I'm wiring up long-running tools in PHP and can't find the right namespaces. Where do the wait tool and the status constant live?**

In the Claude PHP SDK they are `Anthropic\Messages\WaitTool20261101` and `Anthropic\Messages\ToolResultBlockParam\Status`. Both belong to async tools on the Messages API, where you answer a slow call right away as running and send its outcome later.

Build the wait tool, which Claude calls when it has nothing to do until a result arrives, with `WaitTool20261101::with(maxWaitSeconds: 600)` and include it in `tools`. Mark the first result as running by passing `status: Status::RUNNING` to `ToolResultBlockParam::with(...)`.

For a client with 10 retries, the count goes inside `requestOptions`:

```php
$client = new Client(requestOptions: ['maxRetries' => 10]);
```